**`Warning: this sign-in` in Claude Code**

`Warning: this sign-in` is text that a `claude -p` run with text output prints on stderr. A stored claude.ai login ends somewhere between an earlier and a later date, and Claude Code prints the warning when the later date is under 10 days away. Respond by signing in again, with `/login` or `claude auth login`, before the earlier date. On v2.1.318 or later, `claude auth status --text` shows both dates in its `Sign-in` line.